A sticky note on the monitor reads "no uploads, no bulk jobs in prod." That is how a two-person team running a wine-pairing chat widget keeps its production workspace limited to live conversations.

Claude Platform on AWS can enforce the rule through AWS IAM. A Deny statement on that workspace's ARN that lists `aws-external-anthropic:CreateBatchInference` and `aws-external-anthropic:CreateFile` blocks batch processing (`POST /v1/messages/batches`) and file upload (`POST /v1/files`). The pattern is useful when a workspace handles Zero Data Retention (ZDR) data, which must not persist server-side, and it fits this team's rule as well.

Two limits apply. The Deny covers creation only: reading, listing and deleting files or batches, and canceling batches, are not denied unless those actions are listed too. A policy with only a Deny also grants nothing, so it is attached alongside an Allow policy such as `AnthropicInferenceAccess`.